Rosa's company routes Claude Code through an in-house LLM gateway, a service that sits between the tool and the model provider. The gateway's maintainers tell her it does not support one of the thinking-related beta headers her requests carry, and she is considering a small local proxy to strip it.

If the header in question is the interleaved-thinking beta header, no proxy is needed. Setting `DISABLE_INTERLEAVED_THINKING` to `1` prevents Claude Code from sending it. The variable is useful when an LLM gateway or provider does not support interleaved thinking.

On Windows CMD, Rosa sets it before launching:

```batch
set DISABLE_INTERLEAVED_THINKING=1
claude
```

For every future session, she can run `setx DISABLE_INTERLEAVED_THINKING "1"` and open a new terminal.